**Briefing: four common failure points in Zoom Scribe pipelines**

Zoom AI Services Scribe transcribes input that is already a file or storage object. The partner-built Zoom plugin for Claude, in the GitHub repository anthropics/knowledge-work-plugins, has a Scribe Transcription Pipeline use case that identifies four places where such pipelines commonly fail.

**Wrong credential type.** The confusion is between a Build JWT and a normal OAuth token. The Scribe flow laid out in the use case generates a Build JWT before submitting a request.

**RTMS chosen for offline archive transcription.** The plugin's `rtms` skill is for live media streams, and picking RTMS for an offline archive is listed as a failure point. The boundary also holds in reverse: the use case says not to use Scribe for live in-meeting media stream ingestion, nor for bot-style participant join and raw recording. Live streams go to the `rtms` skill, and visible meeting bots go to the `meeting-sdk/linux` skill.

**Expired S3 credentials.** This failure point concerns Scribe batch jobs, the mode meant for long recordings or many files.

**Webhook signature checked at the wrong stage.** In the use case's wording, the fault is "webhook signature verification implemented after JSON parsing instead of on raw body". The signature check belongs on the raw request body, not on data that has already been through JSON parsing.